**I uninstalled a Claude Code plugin, yet my project seems to still want it. What's going on?**

The project's `.claude/settings.json` may still enable the plugin even after you run the uninstall command. Claude Code 2.1.359 (January 5, 2027) made `claude plugin uninstall` point this out: when that settings file still enables the plugin, the command says so, and it also explains how to disable the plugin just for you.

Read the output of `claude plugin uninstall` on that version and follow its instructions if you want the plugin off for yourself only. You can also open `.claude/settings.json` in the project to see whether the plugin is enabled there.